A research assistant named Tobias is drafting instructions so an agent can clean survey exports. He has reached his twenty-third special case (blank rows, merged headers, stray currency symbols) and the draft reads like a reference manual.

He is writing an Agent Skill, whose instructions live in a `SKILL.md` file, and a shorter shape is likely to serve him better. Concise guidance laid out step by step, paired with one working example, tends to outperform exhaustive documentation in Agent Skills. Tobias can write the handful of cleaning steps in order and show a single export being processed correctly. As for the twenty-three special cases, an author who notices that every edge case is getting its own paragraph should stop and ask whether the agent's own judgment would handle most of them better.